**Lab exercise: download a PDF, cache it, and ask Claude about its charts**

In this exercise you use the Anthropic Python SDK and `claude-opus-5-6` to question a PDF that contains charts. No local file is required, because the script fetches the PDF and base64-encodes the downloaded bytes.

```python
import base64
import anthropic
import httpx2

pdf_url = "https://assets.anthropic.com/m/1cd9d098ac3e6467/original/Claude-3-Model-Card-October-Addendum.pdf"
pdf_data = base64.standard_b64encode(
    httpx2.get(pdf_url, follow_redirects=True).content
).decode("utf-8")

client = anthropic.Anthropic()
message = client.messages.create(
    model="claude-opus-5-6",
    max_tokens=1024,
    messages=[
        {
            "role": "user",
            "content": [
                {
                    "type": "document",
                    "source": {
                        "type": "base64",
                        "media_type": "application/pdf",
                        "data": pdf_data,
                    },
                    "cache_control": {"type": "ephemeral"},
                },
                {"type": "text", "text": "Describe any charts in this document."},
            ],
        }
    ],
)
print(message.content)
```

**Step 1.** Run the script. A question about charts is valid because the model is given an image of each page, which exposes charts, diagrams and other non-textual content. The answer can combine visual and textual material.

**Step 2.** Find `cache_control`. It is a key of the `document` block, at the same level as `"type"` and `"source"`, and it marks the PDF for prompt caching, which improves performance on repeated queries. Change only the text block that follows the document and ask a second question.

**Step 3.** Switch to a PDF of your own by replacing the download with these lines:

```python
with open("document.pdf", "rb") as f:
    pdf_data = base64.standard_b64encode(f.read()).decode("utf-8")
```

The encoding call is the same in both cases, and only the origin of the bytes differs.

**Step 4.** Before trying a longer file, estimate its cost with token counting, which can be applied to specific PDFs. After a request, `usage` in the response reports the tokens consumed.